Rosa, a freelance backend developer, added two log lines to the script that feeds the bar at the bottom of Claude Code: one when it starts and one when it finishes. During busy stretches, her log fills with starts that have no matching finish, and she suspects a crash.

The explanation may be cancellation. Her script drives Claude Code's status line, the bar configured through the `statusLine` setting. If a new status line update triggers while a slow script is still running, Claude Code cancels the in-flight script. Since Claude Code displays output only after a script exits with code 0, a run that never finishes contributes nothing to the bar.

Rosa's script does slow work on every run, and it runs frequently during active sessions. She should make it fast enough to complete, for example by caching slow operations such as `git status`.